# Decision Guide: What a Zoom Video SDK for Web Caption Feature Needs to Handle

Not every captioning app uses every part of live transcription in the Zoom Video SDK for Web. The questions below match app needs to the advice in the Zoom plugin's live transcription guide, found in Anthropic's knowledge-work-plugins repository.

**Does the app need text in a different language from the one spoken?** If it does, call `setTranslationLanguage()` on the transcription client. If it does not, leave the call out, because translation is an optional feature.

**Will the app read back past transcriptions?** The method `getFullTranscriptionHistory()` comes with a warning in the guide: when large histories are involved, it may return a Promise. Code that reads the history should therefore not assume the result is available immediately.

**Should the caption interface appear and disappear with captions?** Listen for `caption-enable`, which fires when captions are enabled or disabled and passes a Boolean.

**Does the app offer a language selector?** The host can lock the language, and `caption-language-lock` reports this with a Boolean. A listener can disable the selector when the lock is on:

```javascript
client.on('caption-language-lock', (isLocked) => {
  if (isLocked) {
    // Host has locked the transcription language
    disableLanguageSelector();
  }
});
```

**Should the app react when the host shuts captions off?** Subscribe to `caption-host-disable`. It fires when the host has disabled captions, and like the two events above, its payload is a Boolean.